On Amazon Bedrock, Claude Managed Agents memory stores (beta, all models) have two platform-specific traits. The first concerns the beta header: store requests carry `managed-agents-2026-04-01`, whereas the other three supported platforms use `agent-memory-2026-07-22`, a value that should not be sent to Bedrock. The second concerns access: the agent reaches its cross-session memory through memory tools that the service runs, and no directory is mounted in the sandbox for it. Setup steps for this arrangement come from AWS's documentation.